`claude-haiku-4-5-20251001` and `claude-opus-4-5-20251101` are the two dated model IDs among the models that support structured outputs, the stable Claude Platform feature that makes a response follow a JSON schema sent with the request. Each ends in an eight-digit date suffix, `20251001` for the Haiku model and `20251101` for the Opus model. Other supported IDs, such as `claude-haiku-5-5` and `claude-opus-4-6`, appear without a date.